**Proving that Claude really fixed a bug**

Proof that a bug has been removed comes from a test that predates the fix and that the agent had no ability to alter. To get such a test, have Claude reproduce the bug in test form, run it, and verify that the failure has the expected cause. Commit it before requesting any fix. Claude is then asked to get it passing while leaving the test untouched, and a hook that blocks test-file edits holds it to that. Claude Academy's AI-native SDLC playbook sums up the method as writing the failing test first.